**Seeing the release note before the deploy finishes**

Async tools in Claude Managed Agents (beta) let an agent take your message while a custom tool still runs, and the Python tutorial demonstrates this with a release note requested mid-deploy. The simulated deploy lasts only 2 seconds, though, and may complete before the tutorial's `claude-opus-5-6` agent has drafted the note. Two steps give the draft room to come first: lengthen the fake deploy to 60 seconds, then rerun using a new session. The line to edit is `time.sleep(2)` in the stand-in function `run_deploy`, which becomes `time.sleep(60)`.